Breach of fiduciary duty opens the fiduciary and corporate group of element templates in the claim-chart skill of Anthropic's litigation-legal plugin. The baseline has four elements: existence of a fiduciary relationship; breach of a fiduciary duty, which may be the duty of care, the duty of loyalty, or the duty of good faith; causation; and damages, or in equity unjust enrichment / disgorgement. These elements are a starting point, and the law of the controlling jurisdiction, as stated in its pattern instruction or statute, governs.